Claude Duet, a proactive agent, can keep checking a user's connected apps and the web. This allows the user to ask for work that starts when something changes over time. A Claude chat differs on this point: there, the person has to know about a problem or opportunity before they can ask for help, so the work is limited to what they notice or choose to begin.